**The `event_deltas[]` query parameter (Bedrock thread stream)**

`event_deltas[]` is an optional query parameter of Stream Session Thread Events, the beta Claude Managed Agents endpoint on Amazon Bedrock at `GET /anthropic/v1/sessions/{session_id}/threads/{thread_id}/stream`. When it is set, that connection also receives streaming deltas, named `event_start` and `event_delta`, while an event is still being produced and before the event itself arrives. Deltas are best-effort. The complete content comes in the final event when that event is produced.